**Q: I maintain an MCP server over HTTP. Are there proposals on error handling, transport details or tracing that I should look up?**

Yes, five Model Context Protocol (MCP) Specification Enhancement Proposals (SEPs) cover that ground, all Standards Track and all Final.

On errors, SEP-1303 is "Input Validation Errors as Tool Execution Errors" (created 2025-08-05), and SEP-2164 is "Standardize Resource Not Found Error Code" (2026-01-28).

On transport, SEP-1699 supports SSE polling via server-side disconnect (2025-10-22), and SEP-2243 standardizes HTTP headers for the Streamable HTTP transport (2026-02-04).

On tracing, SEP-414 documents OpenTelemetry trace context propagation conventions (2025-04-25).

Each is available by number on the MCP docs site; the tracing one, for instance, is at `/seps/414`.